Timing an experimental setting calls for somewhere to put it while the measurement is under way. For latency work on a Claude API application there are two options. One is the test runner, and the other is a flag that the setting sits behind. Either choice satisfies the rule for measurement-only settings in `/claude-api latency-optimize`, the claude-api skill's workflow for cutting time per completed task, and the rule holds however the user chooses to work.